`/write-spec` is a command in the Product Management plugin, which is listed in the Claude marketplace on claude.com. It generates structured PRDs (product requirements documents). The starting point can be either a problem statement or a feature idea. According to the plugin's listing, the resulting PRD comes complete with user stories, requirements prioritization, and success metrics.